Merge conflicts are a risk that contributors accept when they patch most files in the anthropics/anthropic-sdk-go repository by hand. A manual patch is kept from one generation to the next, but it may collide with changes that the code generator makes. The reason is how the library is produced: most of the Anthropic SDK for Go is generated code, as its contributing guide states.